Organization effort limits in Claude Code let admins on Claude Enterprise plans set a maximum effort level per model for each custom role. The feature requires Claude Code v2.1.195 or later. Effort limits travel together with organization model restrictions, the Enterprise control that disables individual models for members, and they reach the same sessions. That means sessions on the Anthropic API and on LLM gateway deployments only.